**Every resource on a Managed Agents session has an `id`, right? I want to index them by ID in PHP.**

Not every one. With the Claude PHP SDK, `$client->beta->sessions->resources->list($session->id)` returns the session's resources in its `->data` array, and each entry carries a `type`. The exception to your assumption is the `memory_store` type: those entries have no `id`. Check the type before you read the ID, and skip memory stores.

```php
$listed = $client->beta->sessions->resources->list($session->id);
$typesById = [];
foreach ($listed->data as $entry) {
    if ($entry->type === 'memory_store') continue; // has no id
    $typesById[$entry->id] = $entry->type;
}
```

An index built this way leaves memory stores out. If you need to count or report them as well, handle them by `type` in the branch that currently skips them.